Does reply quality fall when the main support agent drafts its own responses to tickets? The customer-support breakout, an exercise in Anthropic's agent-sdk-workshop repository, invites participants to find out by changing which components the agent has. The way to run the test is to take out the helper agent that otherwise does the drafting, the `writer` sub-agent, and then judge the replies that the main agent produces directly.